Dana has just become the person who sets up Claude Code for a small game studio. Her list of requests is mixed: the artists want asset-naming rules followed, the programmers want project conventions respected, and the producer wants a connection to the studio's task tracker. She has been putting everything in one place and suspects that different requests call for different mechanisms.

Claude Code offers several ways to customize its work, and the Claude Academy course "Introduction to agent skills" teaches how to choose among five of them for a given use case: skills, CLAUDE.md, subagents, hooks, and MCP servers. Skills are guidance written once that Claude Code reads automatically when a request matches. After the course, which has 6 lessons and takes about 1 hour, Dana can go through her list and decide which of the five suits each request.